**Q: Our support bot moved to Claude Fable 5.1 and now explains eight-step setup procedures as paragraphs. The system prompt still says "avoid markdown," which we added a while back. Related?**

Probably. Rules like that were written because earlier models overused bullets and bold in chat. Claude Fable 5.1 leans the other way: it uses bold less, and it is less likely to reach for headers, lists, or quotation marks. Your old rule pushes in a direction the model already goes.

Either delete the anti-formatting language or swap it for a rule that states when specific formatting is appropriate. For a support bot, that could mean telling Claude Fable 5.1 to use lists when asked, or when the content is multifaceted enough that they help with clarity.